Some Claude models offer fewer steps of token spend than others, so a test loop written for one model may need shortening for another. If a model has neither of the two top steps, the Python loop keeps only three:

```python
for effort in ("low", "medium", "high"):
    ...
```

These steps are the Claude API's effort levels. The complete ladder climbs from `low` through `medium` and `high` to `xhigh`, and it ends at `max`. The last two are the levels whose support has to be checked per model.